Enabling `javascript_exec` in the Claude API's browser use tool lets Claude execute JavaScript in a browser your application runs. The member is off by default, and this `tools` entry turns it on:

```json
{"type": "browser_toolset_20260801", "configs": {"javascript_exec": {"enabled": true}}}
```

Turn it on only if your executor, the code that runs Claude's browser calls, implements it and the task needs it. Because it runs with the page's full privileges, use it only in sessions that hold no credentials.